**Two citations, identical block indices**

*My overview page and my pricing page are both cited with `start_block_index: 0` and `end_block_index: 1`. Did Claude cite the same thing twice?*

No. In the Claude Messages API, block indices are relative to one search result's own `content` array, and `search_result_index` says which result is meant. Suppose `claude-opus-5-6` gets "https://docs.company.com/overview" as a `search_result` in the first user message and "https://docs.company.com/pricing" in a later `tool_result`, with citations enabled on both:

| `source` | `search_result_index` | `start_block_index` | `end_block_index` |
| --- | --- | --- | --- |
| https://docs.company.com/overview | 0 | 0 | 1 |
| https://docs.company.com/pricing | 1 | 0 | 1 |

The overview appears first in the request, so it is 0, and pricing is 1. The block ranges match because each result holds just one text block, and the end index is exclusive.